`ExitWorktree` is the Claude Code tool Claude uses to leave a worktree, a separate git working directory with its own branch. After a resumed session has been returned to its worktree, Claude can call `ExitWorktree` to get out, provided the session has that tool. Earlier releases differed: before Claude Code v2.1.212, a non-interactive resume stayed in the starting directory, and `ExitWorktree` reported that there was no active worktree session to exit.